The estate-and-tax-brief skill, included in Anthropic's Claude for Financial Advisors plugin, tells Claude to lead its chat response with the brief's Executive Summary, two or three plain-English sentences on the household's overall estate-funding picture. The comparison table of intended versus actual titling and the prioritized flags stay in the file. For any flagged mismatch, Claude is to recommend that the advisor involve the household's estate attorney before advising the client on next steps.